**Starting worktrees from current work and sharing `node_modules`**

Suppose every git worktree that Claude Code creates should begin at the commit you are on now and should reach the existing `node_modules` folder through a symlink. A single settings.json block covers both needs:

```json
{
  "worktree": {
    "baseRef": "head",
    "symlinkDirectories": ["node_modules"]
  }
}
```

Branching from the current `HEAD` comes from the `"head"` value of `baseRef`, and the link comes from the entry in `symlinkDirectories`. Both belong to Claude Code's `worktree` setting.